**`parentSettingsBehavior` with `allowedAdminConsoleOrgUUIDs`**

`parentSettingsBehavior` is a managed setting that affects whether Claude Code applies the settings that Claude Desktop passes to its sessions. Set it to `"merge"` on a computer that has `allowedAdminConsoleOrgUUIDs` (the list naming the Enterprise Admin Console organization) and also runs Claude Desktop on the organization's provider. Without it, Claude Code ignores what Claude Desktop passes, including the sandbox for Code sessions.

```json
{
  "allowedAdminConsoleOrgUUIDs": ["xxxxxxxx-xxxx-xxxx-xxxx-xxxxxxxxxxxx"],
  "parentSettingsBehavior": "merge"
}
```